**Worked Example: From Weak Results to a Paused Campaign**

Suppose a marketer runs ads on Instagram and TikTok and suspects that some of the budget is not producing conversions. This hypothetical walk-through shows where parts of Adspirer Social Ads, Adspirer's Claude plugin for Meta and TikTok advertising, would fit, based on what its listing says each part does.

*Measuring.* The marketer starts with the `adspirer-social-ads-performance` skill. It looks at spend, CPA (cost per acquisition), ROAS (return on ad spend), CTR (click-through rate) and pacing, compares periods, and runs attribution and tracking checks. The analysis is read-only.

*Locating the waste.* Next comes the command:

```
/wasted-spend
```

It identifies Meta and TikTok spend that is not converting, for example in campaigns, ad sets, placements or tired creatives. Each fix it proposes waits for the marketer's approval before being applied.

*Refreshing the ads.* If tired creatives turn up, `adspirer-social-ad-creative` is the relevant skill. It covers fatigue analysis, new ad copy and creative concepts, and it proposes tests grounded in brand and performance evidence.

*Building.* To put new creative into a fresh campaign, the marketer turns to `adspirer-social-campaign-launch`, which plans and creates Meta and TikTok campaigns with approved budgets, targeting, creative, paused creation and readback.

Since this job runs through several stages, it is also the kind of multi-step paid-social work intended for `adspirer-social-advertising-agent`. Using the plugin's skills, that agent coordinates analysis, creative research, planning and approved paused builds.